Adding up 20 pages of results fetched in sequence costs a Claude agent 20 round trips. For each page, the model must be sampled, incurring a fresh time to first token (the delay before output starts), and your code must run the tool and send the result back before the next page can be requested. All of the rows enter the conversation and get read, although a single sum was the goal. This is how the ordinary tool loop with direct tool calls works on the Claude API.